The top-level classifier in an example hierarchy for Claude ticket routing sorts support tickets into "Technical Issues," "Billing Questions," and "General Inquiries." Every one of the three has a sub-classifier that refines the result. Billing Questions divides into Invoice Clarification, Payment Processing, and Refund Requests. Technical Issues includes Software Installation, Hardware Troubleshooting, and Network Connectivity, while General Inquiries includes Product Information, Order Status, and Partnership Opportunities.